**Q: Our Claude Code traces go to OpenTelemetry. My understanding is that system prompts only show up in them if we opt in. Is that right?**

That's right. Claude Code 2.1.346 added `OTEL_LOG_SYSTEM_PROMPTS`, and it is off by default. With it turned on, custom system prompts and appended system prompts are placed on OpenTelemetry trace spans, in both terminal sessions and SDK sessions.

The same release also changed an existing option. `OTEL_LOG_TOOL_DETAILS` now additionally puts the names of the tools offered to the model on OpenTelemetry trace spans. If you already have that one enabled, expect those tool names to appear on your spans once you are on 2.1.346.